**Q: One of our organization's Claude plugins has sensitive info in it, but I can't delete it until next week. Is there a stopgap?**

Yes, you can hide it. In Organization settings > Plugins & skills (Claude Team and Enterprise plans), set the plugin's installation preference to "Not available" for everyone. On Enterprise plans, include every group that has its own setting for that plugin, because a group-level setting replaces the organization-wide one for that group's members.

Hiding keeps the plugin out of members' view, but nothing is deleted and all versions remain. You still need to delete the plugin and add the fixed one later. If it contained a password or key, change that right away, since people may already have a copy.